**Troubleshooting: citation highlights cover one unit too many**

*Symptom.* An application built on the Claude API's citations feature labels a PDF citation "pages 5–6" although the quoted sentence is on page 5. Plain text highlights run one character into the next sentence, and list citations mark an extra item.

*Cause.* The code treats end indices as inclusive. In Claude API citations, every end index is exclusive: it names the first position after the cited range.

*Check.* A single response can mix citation types, because the type follows the document being cited. Compare your output with these cases:

| Document | Citation `type` | Start | End | What is cited |
| --- | --- | --- | --- | --- |
| PDF | `page_location` | `start_page_number: 5` | `end_page_number: 6` | Page 5 |
| Plain text | `char_location` | `start_char_index: 0` | `end_char_index: 20` | "The grass is green. " |
| Custom content | `content_block_location` | `start_block_index: 0` | `end_block_index: 1` | The first block |

In the plain text row, the document reads "The grass is green. The sky is blue." The second sentence starts at character 20, the same number at which the first citation ends, so the ranges touch without overlapping. Custom content means a document whose chunks you supplied as a list of content blocks.

*Fix.* Branch on the citation's `type`, read the matching pair of fields, and stop before the end value. The last page shown is `end_page_number` minus one. Keep the starting bases apart as well: character and block indices are 0-indexed, whereas page numbers are 1-indexed. A `start_block_index` of 0 is the first block you sent.